# Support thread: three validation runs, three different results

*An internal help channel at a Claude Enterprise organization that uses the Plugins API's `validate_repository` endpoint to pre-check its public GitHub marketplace.*

**Priya:** My call succeeded but shows `valid: false`. I passed `ref="relase-candidate"`.

**Tomás:** That is a typo, yet it is well-formed, so the server does not refuse it. `manifest_error` should say the branch was not found. A `ref` gets a `400` when it is empty, longer than 255 characters, contains `..`, or uses anything outside ASCII letters, digits, `.`, `_`, `-`, `+`, and `/`.

**Priya:** Fixed. Now I get `marketplace_host_timeout`.

**Tomás:** Send the identical request later. That code marks a transient condition, and so do `marketplace_host_rate_limited`, `marketplace_host_server_error`, `marketplace_host_unreachable`, `marketplace_repo_access_denied`, `marketplace_sync_transient_fetch_budget_exhausted`, and `marketplace_validate_network_error`. `marketplace_validate_deadline_exceeded` is the eighth, though it is only usually transient. A later success is possible, not promised.

**Priya:** The third run worked. `deploy-helper` is in `plugin_errors` with `marketplace_sync_bin_directory_not_allowed`, but its `error` text describes two things.

**Tomás:** Fix both. When a plugin has several problems, `error_code` belongs to the first, and `error` strings all the messages together.

**Priya:** Another plugin has the warning `marketplace_sync_plugin_not_scannable`. We don't scan plugins, so why is it there?

**Tomás:** The report includes it whether or not the organization scans. It is validation's estimate that the files are too repetitive for the content scan, and as a warning it does not make `valid` false. If scanning gets turned on, don't rely on it alone, because a scan can end `errored` for a plugin that never drew the warning.